**Output and exit codes with `CLAUDE_CODE_DROP_UNAVAILABLE_DEFERRED_TOOL=1`**

`CLAUDE_CODE_DROP_UNAVAILABLE_DEFERRED_TOOL=1` makes a resumed Claude Code run drop a tool call that a `PreToolUse` hook deferred and whose tool is unavailable. With a prompt, the run writes two results: first the `tool_deferred_unavailable` result with an empty `result` field, then Claude's answer in a second result. It exits with code 0 unless that answer is an error. If you set the variable and send no prompt, the run still drops the call but exits with code 1.